# Timeline: a Message Batch from cancel call to final results

The Message Batches API processes many Claude Messages requests asynchronously, and a batch that is still processing can be canceled. Cancellation unfolds in three moments, shown here with the Python SDK.

**Moment 1: the call returns.**

```python
import time
import anthropic

client = anthropic.Anthropic()
MESSAGE_BATCH_ID = "msgbatch_01HkcTjaV5uDC8jWR4ZsDV8d"

message_batch = client.messages.batches.cancel(MESSAGE_BATCH_ID)
```

The field `processing_status`, which reports the stage that a batch is in, now reads `canceling`. Anthropic's example response for a two-request batch is an object with `"type": "message_batch"` and `cancel_initiated_at` set to `2024-09-24T18:39:03.114875Z`. Both `ended_at` and `results_url` are `null`. Its `request_counts` lists 2 under `processing` and 0 under `canceled`, so at that instant no request has been counted as canceled.

**Moment 2: the wait.** Cancellation is not final while the status is `canceling`. The polling loop that detects normal completion also detects the end of a cancellation:

```python
while True:
    message_batch = client.messages.batches.retrieve(MESSAGE_BATCH_ID)
    if message_batch.processing_status == "ended":
        break
    time.sleep(60)
```

**Moment 3: the batch has ended.** A canceled batch finishes with the status `ended`, the same value that an uninterrupted batch reaches. It might hold partial results, because requests that were processed before the cancellation can have produced output. Read the results before deciding what to send again:

```python
for result in client.messages.batches.results(MESSAGE_BATCH_ID):
    print(result.custom_id, result.result.type)
```

A result of type `canceled` marks a request that never reached the model, and you aren't billed for it. Results can arrive in any order, so match each one to its request by `custom_id`.